**Q: What should I say to my current AI service to get my memories out for Claude? Just ask for a summary?**

Skip the summary. Anthropic recommends a prompt written to get all your context in one chat, and it tells the service not to summarize, group, or omit any entries. It asks for every stored memory, plus context learned from past conversations, in a single code block that's easy to copy. Each entry takes this format:

```
[date saved, if available] - memory content
```

The prompt also asks the service to preserve your words verbatim where possible and, after the code block, to confirm whether the set is complete or whether any entries remain. Claude's import flow displays the full prompt. Imports are experimental, so Claude may not incorporate everything.